**`client.beta.agents` methods**

`client.beta.agents` manages agents in Claude Managed Agents (beta) from the Python and TypeScript SDKs. It offers five methods, `create`, `retrieve`, `update`, `list` and `archive`, and no delete method. A nested `versions` resource lists an agent's versions through `agents.versions.list`. The Go SDK provides the same operations under `client.Beta.Agents`.

```
Python / TypeScript
client.beta.agents.create / retrieve / update / list / archive
client.beta.agents.versions.list

Go
client.Beta.Agents.New / Get / Update / List / Archive
client.Beta.Agents.Versions.List
```